Swap Curve Strategy is one of the Fixed Income & Rates workflows in the LSEG plugin for Claude. It builds a full swap curve with government and inflation overlays. It computes curve metrics such as 2s10s slope, the gap between two-year and ten-year rates, and butterflies, which compare three points on the curve. It also gives trade recommendations that are DV01-neutral, meaning balanced in their sensitivity to a one basis point rate move.